**Q: We have several small customers on Enterprise Frontier Safeguards through Amazon Bedrock. Can they share one project? And could I recycle the project of a customer who left?**

No to both. Under Enterprise Frontier Safeguards (EFS), each end customer is isolated in a Bedrock project of their own, and neither a project nor a user profile may ever be reused for a different end customer. The separation lets Anthropic isolate an issue with one customer from the rest.

Create a new project each time with the AWS CLI:

```bash
aws bedrock create-project \
  --name example-co \
  --data-retention mode=aws_review \
  --region us-east-1
```

Save two values from the response: the project's ID and its ARN. Both are used when you link the project to that customer's user profile.